Weekly statistics for a bike-share repair dispatcher claim 80 approved actions, while the mechanics remember about 40. The reporting job merges the main feed with each helper agent's feed and removes duplicates by event identifier.

In Claude Managed Agents (beta, header `managed-agents-2026-04-01`), that key fails for tool responses. A `user.tool_confirmation` (an answer to a permission request) or a `user.custom_tool_result` (a custom tool's output) can appear on both the primary thread, which is the session-level stream, and the subagent's own session thread. The two copies can have different `id` values, so the job counts them as separate actions.

The fix is to match on `type` together with the call's identifier. For confirmations, compare `type` and `tool_use_id`. For custom tool results, compare `type` and `custom_tool_use_id`. Two events that agree on that pair are copies of one response.